The API keys page of admin.claude.com (https://admin.claude.com/api-keys, under **Identity and access**) is where you create a Claude Admin API key that works across all organizations under a parent organization. Use it to replace a key that reads other organizations too, since a key made in claude.ai covers your own organization only. The parent organization must be enrolled in Centralized Management and must include a Claude Enterprise organization. If it doesn't meet both conditions, create a key in each organization.